**Current state versus a record of changes**

Reading a Slack channel through the beta Claude Tag API, available to Claude Enterprise organizations, returns the values the channel stores in `settings` and the level each stored value comes from in `sources`. That describes the present state. A change to Claude Tag, which is Claude working as a Slack teammate, also produces a record when it is made. The events it records are Claude Tag Activity Feed events.